Basel III/IV ratios and the output floor, Pillar 2 under ICAAP/SREP, and CRR2 buffers are among the topics that one Claude marketplace listing claims for its 30 regulatory-capital functions. The same listing also names FRTB and MiFID II, pairs EMIR with SFTR, and groups AIFMD, UCITS and Solvency II together. These functions come from pyvar and are run by pyvar-regulatory, the skill included in the Pyvar Regulatory plugin.